Resumable Messages, a beta Claude API feature, changes how a paused turn with the advisor tool (also beta) is picked up again. When the request enables Resumable Messages and the response ends with `pause_turn`, continue it by using the response's resumption token. A continuation request that has Resumable Messages enabled but supplies no token can return a 400 error.